`subjectAltName` (the SAN) on a manually generated MCP tunnel server certificate must include `*.<tunnel-domain>`. MCP tunnels are a Claude Platform research preview. The certificate serves inner TLS, which travels inside the plain WebSocket stream that the tunnel's proxy listens on. An extension file supplies the SAN together with the authority key identifier and the server-authentication usage, with `TUNNEL_DOMAIN` exported beforehand:

```bash
cat > data/tls.ext <<EOF
subjectAltName = DNS:${TUNNEL_DOMAIN},DNS:*.${TUNNEL_DOMAIN}
authorityKeyIdentifier = keyid,issuer
extendedKeyUsage = serverAuth
EOF
```